`Ctrl+T` toggles the task list view in Claude Code, showing or hiding Claude's to-do checklist in sessions that have the task-tracking tools. The display shows up to five tasks at a time. When Claude hasn't created any checklist items yet, pressing it has no visible effect, since there is nothing to show. For the complete list, or to remove the items, ask Claude directly with "show me all tasks" or "clear all tasks".